**`routes` and `servers` in an MCP tunnel on Docker Compose**

The `routes` key and the `servers` key both list the routes of a Claude Enterprise MCP tunnel, so every route appears twice. In the proxy config, `config/mcp-proxy.yaml`, `routes` maps each name to its internal URL:

```yaml
routes:
  docs: http://docs-mcp.example.corp:8080
```

In the tunnel client config, `config/tunnel-client.yaml`, `servers` repeats only the name:

```yaml
servers:
  - name: docs
```

If you're deploying another install of a tunnel that already exists, give it the same routes.